To check a new setup, an engineer at a bird-call identification app writes down a test: have one of the roles made for Anthropic ask the AWS key service directly to decrypt something. She needs to know whether success or refusal is the expected result.

Refusal is. In customer-owned storage on Amazon S3 for Enterprise Frontier Safeguards (beta), `kms:GenerateDataKey` and `kms:Decrypt` carry the `kms:ViaService` condition for Amazon S3 in the bucket's region. A role can encrypt and decrypt with the key only through Amazon S3, not by calling AWS KMS itself.

The scope is limited in a second way: every KMS permission those roles hold applies only to the key that the setup file creates for the bucket. She can confirm both limits in the CloudFormation template or Terraform file, which shows each role's full policy.